Support staff at an appliance-repair helpdesk want a simple page that lists the files stored for the team's Claude assistant. The developer building it gives the page read-only access and expects that to expose metadata only, with downloads needing something stronger.

Claude Models on Google Cloud (Anthropic managed) doesn't split the two. One Google Cloud IAM permission, `files.get`, authorizes both of these routes:

```
GET /v1/files/{file_id}
GET /v1/files/{file_id}/content
```

The first returns a file's metadata and the second downloads its content. The listing itself, `GET /v1/files`, needs `files.list`. Both permissions are in all three predefined roles: `roles/claude.admin`, `roles/claude.user` and `roles/claude.viewer`.

So `roles/claude.viewer`, granted on the Google Cloud project, covers the listing page, and it can download files too. If the team later wants a download button, the page's role doesn't have to change.